Connection problems, duplicate webhooks and missing data are the common issues named for anyone troubleshooting a Zoom Realtime Media Streams (RTMS) integration. Before that troubleshooting step, a newcomer configures media types, of which there are five: screen share, chat, transcript, video and audio. Both lists appear in the Quick Start Path of zoom-rtms, the reference skill for RTMS in the partner-built Zoom plugin in the anthropics/knowledge-work-plugins repository.